**A plugin list that has grown too long**

Priya builds mobile apps and has installed a dozen Claude Code plugins from marketplaces over the past year. She can't remember which ones she still relies on, and she has started keeping a text file of guesses.

Claude Code already tracks this on her machine. She runs `/plugin` at the prompt of a Claude Code session and opens the **Installed** tab. An enabled marketplace plugin that she installed herself moves under a **Not used recently** header once it has gone unused for at least 14 days and 10 sessions. Selecting a plugin shows its details, which include a last-used time.

If her organization sets `strictKnownMarketplaces`, Claude Code shows neither the header nor the last-used time. Some plugins, such as her favorites and those enabled through managed settings, never appear under the header.